**Q: My rollback plan for trimming plugins from a Claude Tag Bundle is to save the old `plugin_ids` and resend them. Solid?**

Don't count on it. Taking a plugin off a Bundle, the object that gives Claude tools in Slack, can be hard to undo. The Claude Tag API can't add some removed plugins back, for example one that's limited to a group of members. Organizations with restricted changes, which include those that store data outside the US, might be unable to add any back.

Since an update removes every plugin left out of the list, an accidental omission carries the same risk as a deliberate removal. Check the list before sending it. The API is in beta and available to Claude Enterprise organizations only.